**Can I get Claude Code to run a plain shell command in the background and check on it later?**

Yes, Claude Code 2.1.154 added this to `claude agents`, the view for background sessions. Type an exclamation mark followed by your command, and it runs as a background session that you can attach to and detach from:

```
! <command>
```

The same feature is available from your shell's command line without opening the agents view. In that form you pass the `--bg` and `--exec` flags and put the command in single quotes:

```bash
claude --bg --exec '<command>'
```